Moving a schema-constrained Claude request from a cURL test or an `ant` CLI command into Python changes the syntax but not the structure. In all three, the JSON schema object sits under the key `schema`, next to `type` with the value `"json_schema"`, and that pair lives in `format`.

```python
output_config={
    "format": {
        "type": "json_schema",
        "schema": {
            "type": "object",
            "properties": {"paid": {"type": "boolean"}},
            "required": ["paid"],
            "additionalProperties": False,
        },
    }
}
```

The outermost field, which turns on structured outputs through its `format` entry, is `output_config`.